**We manage our laptops with Jamf. Is there anything ready-made for pushing Claude Code settings out to everyone?**

There is a set of examples to start from. The anthropics/claude-code GitHub repository has an `examples/mdm` directory, where MDM means mobile device management, the tooling that administrators use to configure a fleet of machines. It holds example templates for deploying Claude Code managed settings, the settings an administrator sets centrally, through Jamf, Iru (Kandji), Intune, or Group Policy. Jamf is therefore covered. Treat the templates as starting points and adjust them to fit your needs. They are community-maintained and may be unsupported or incorrect, so the correctness of what you deploy is your responsibility.